**Q: The connection test in Claude Desktop passes, so our gateway's certificate chain must be complete. Why do Claude tab sessions still fail with `UNABLE_TO_VERIFY_LEAF_SIGNATURE`?**

A passing test doesn't prove the chain is complete. In Claude Desktop on third-party (3P), the app can fetch a missing intermediate certificate itself, but Claude Code can't. An LLM gateway that omits its intermediate certificate can therefore pass the app's connection test while sessions fail with `SSL certificate verification failed (UNABLE_TO_VERIFY_LEAF_SIGNATURE)`.

Check directly which certificates the gateway sends, and if the intermediate that issued the gateway's certificate is absent, have the gateway or its load balancer send the full chain. The same message can also come from a private certificate authority that the device doesn't trust.